**Q: I administer our Claude organization, which has several Workspaces. Who can reach a batch's output, and can I switch off downloads from the Console?**

A Message Batch and its results are isolated within the Workspace where the batch was created. There are two routes to them: API requests made in that same Workspace, and users who have permission to view Workspace batches in the Console. An API request from another Workspace can't access the batch.

As for downloads, yes. Downloading batch results in the Console can be disabled for the whole organization or on a per-workspace basis, so you can choose whichever scope matches how your teams are set up.